In the cloud console, an on-call engineer for a live-trivia app sees two actions next to an encryption key: disable and delete. He wants to cut off Anthropic's access to the app's Claude Platform data for now. The key is a customer-managed key (CMEK), held by the company and used by Anthropic to encrypt the workspace's data, and the two actions aren't equivalent. A disabled or revoked key can be re-enabled, or Anthropic's access to it restored. Deleting the key can't be undone, so disable is the action that fits his goal. Anthropic recommends learning this before a key is attached at all, because the attachment is permanent. The three things to read up on first are what revoking or disabling a key does, what the key encrypts, and which features a key turns off.